`were not installed, because ...` is the note Claude Code shows on a plugin whose dependency install can't run, and it names the reason. Examples are a Yarn, pnpm, or `bun.lockb` lockfile, or a lockfile whose package manager isn't installed on this computer. Updating the plugin doesn't install the packages while that reason stands. A lockfile problem has to be fixed by the plugin's author, who replaces the file. For a missing package manager, install it and then update the plugin.